**Keeping Claude from settling on one cause of a sales drop**

A manager who asks Claude why a sales team's results fell wants more than a single explanation examined. The prompt can direct Claude to look at market metrics and industry changes, then at individual performance and organizational changes, and finally at customer feedback. Each area becomes an instruction to follow. This is the process steps technique from Claude Academy's Building with the Claude API course, applied to a problem with several possible causes.